**Why some approvals open the task first**

Suppose Claude, in a Cowork project thread, requests an artifact that can use the user's connectors without asking. The app opens the task before the user answers, since the full scope of what would be allowed appears only on the task's own card. Few requests work like this. For the others, the user reads what Claude wants to do on the thread's card in the project and approves from there. This applies to Claude Desktop with an organization's own model provider and the project coordinator on.